Two files sit in the deployment folder of a home-inspection scheduling product: one holds a key and the other a certificate. The developer enabling outbound access for the product's agents needs to tell the self-hosted Claude Managed Agents server about each of them.

Both files relate to the egress gateway, the proxy through which sandboxes reach outside hosts. The key is what the gateway presents to the server, and the path of its file goes in `egress.gateway_key_file` (env `CMA_EGRESS__GATEWAY_KEY_FILE`). The certificate is the PEM certificate of the gateway's certificate authority, and its path goes in `egress.ca_cert_file` (env `CMA_EGRESS__CA_CERT_FILE`).

Each setting takes a path, not the file's contents, and neither has a default. Both are required once `egress.gateway_enabled: true` is set, as is `egress.gateway_proxy_address`. With the gateway off, leave them unset, or the server won't start.